# Forum thread: "continue" does nothing after my agent hit its budget

**Question.** I use the Python SDK with Claude Managed Agents (beta header `managed-agents-2026-04-01`). My session went idle with `stop_reason.type` of `budget_reached`. I sent this, which normally gets the agent moving again:

```python
client.beta.sessions.events.send(
    session.id,
    events=[{"type": "user.message",
             "content": [{"type": "text", "text": "Please continue"}]}],
)
```

No work happened. Is there a different event for resuming?

**Accepted answer.** There is none. `user.message` is the right event for starting an agent's work and for continuing it, but no event you send resumes a session paused at its budget. That stop reason means the session's tracked list cost reached the budget. Remove the budget, or change it to a value above the list cost consumed so far, and the paused work restarts by itself. The amount is in cents, so "500" is $5. On resuming, the session emits one `workflow_run.status_running` event per workflow run that the budget paused. Runs paused by an interrupt are left paused.

**Follow-up.** In ordinary sessions, how do I tell whether a message I sent has been handled?

**Reply.** Read `processed_at` on the event in the session's history. It is set when processing finishes and is empty while your event is queued behind earlier events. Empty means `None` in Python and Rust, `nil` in Ruby, `Optional.empty()` in Java, `time.Time{}` in Go, and `null` otherwise. Java and PHP call the field `processedAt`, while C# and Go call it `ProcessedAt`.

Three events skip the empty stage. `user.custom_tool_result`, `user.tool_result`, and `user.define_outcome` are processed on receipt, so their echoes already have the timestamp.